**What to resend after a rejected Claude Tag write**

Suppose one request carried acceptable `instructions` along with an archived environment in `environment_id`, and the environment was refused. The instructions weren't saved either, so the corrected request needs every intended setting and not only the fixed one. If the failed call also set up the Slack channel, that part held, and Update Slack Channel can apply the settings. This all-or-nothing handling of the `settings` object is part of the beta Claude Tag API for Claude Enterprise organizations.